Call intelligence, renewal automation, and customer dashboards can be built and maintained by a revenue team with no prior production coding experience, as one Anthropic customer story describes. The ten-person business-to-business revenue group in that story had not written any production code six months earlier, and it did the building with Claude Code. The group works at OpusClip, the AI video clipping platform.